**Q: Our users often come back to a conversation after two or three weeks. Will the agent's files have expired by then? We host Claude Managed Agents ourselves on Docker Compose.**

Unless you change the setting, yes. In self-hosted Claude Managed Agents on Docker Compose, a session that is idle with no tool call waiting has its `/workspace` volume removed 7 days after its last turn. To keep volumes longer, set `CMA_SANDBOX_WORKSPACE_KEEP` in `.env`, using days or hours:

```
CMA_SANDBOX_WORKSPACE_KEEP=30d
```

A value like `12h` shortens the period instead. A session that is waiting for your client or a worker to answer a tool call is treated differently: it keeps its volume for as long as it waits. Volumes share the database's disk with no size limit, so watch free space if you retain them longer.